**An advisor skipped by the main model but usable elsewhere in the session**

Suppose a Claude Code session runs Opus 5 as its main model and has Sonnet 5.5 configured as the advisor, the model consulted for guidance in the deprecated advisor tool. Opus 5 accepts only Fable or Opus 5 or later, so its requests go out without Sonnet 5.5. A subagent running Sonnet 5, which accepts Sonnet 5 or later, may still consult it. The reason is advisor inheritance: subagents receive the configured advisor and test the pairing against their own model, not the session's main model.